### Error codes added in Anthropic PHP SDK 1.15.0

`api_key_requester_unconfirmed` was added to the Admin API as an error code in version 1.15.0 of the Anthropic PHP SDK, released on 2026-11-30. Every feature in that release concerned errors. Workspace updates gained the `user_profile_cleared` error code, and cost reports gained error codes for their size limits. Since version 1.5.0, the SDK's `APIStatusException` has had a `getErrorCode()` method.